`"jwks": { "type": "discovery" }` on an Anthropic federation issuer makes Anthropic look up a SPIRE trust domain's signing keys itself. Anthropic requests `/.well-known/openid-configuration` from the registered `issuer_url`, then follows the `jwks_uri` in that document to the keys. For SPIRE, the SPIFFE reference implementation, `issuer_url` is the public URL of the OIDC Discovery Provider, the helper that publishes those endpoints. This registration is part of Workload Identity Federation for the Claude API:

```json
{
  "name": "spire-prod",
  "issuer_url": "https://oidc-discovery.prod.example.com",
  "jwks": { "type": "discovery" }
}
```